The release pipeline for a furniture retailer's catalog site runs `ant` CLI commands against the Claude API on each merge. Olek copied the setup from his own machine, starting with `ant auth login`, and the job cannot get past that step because nobody is there to approve it in a browser.

`ant auth login` opens a browser-based OAuth flow against the Claude Console and is intended for local development and scripting on a developer's own machine. Adding `--no-browser` does not remove the person: it prints an authorize URL, and someone must paste the returned code into the terminal.

For non-interactive workloads such as CI, servers and containers, the option to use is Workload Identity Federation, Claude Platform's non-interactive authentication method. Once the pipeline is set up that way, Olek can check which credential source the CLI selected, with federation among those it reports:

```bash
ant auth status
```

The command reports status and is not a health check, so the job should not branch on its exit status.